**Decision guide: choosing a Mode for Inference hooks**

Inference hooks let a Claude Enterprise organization hold items for an allow or deny verdict from its AI security server before Claude processes them. Prompts and tool calls are the default, and uploaded files with their Microsoft Purview sensitivity labels (MIP labels) can be checked in beta. The **Mode** menu under **Failure handling** determines what occurs while the server is unreachable or verdicts time out.

**Pick Block the request** if inference should stop whenever no verdict can be delivered. This is fail closed.

**Pick Allow the request** if requests should keep flowing during an outage. They reach the model without inspection, which is fail open. The name covers failures only: with **Enforce verdicts** on, a deny still blocks the request under this mode, just as it does under **Block the request**.

**Pick Shadow mode** when you're rolling out. It's a rollout tool and not a failure policy. With **Enforce verdicts** on, the server receives what you chose to check and returns verdicts, yet a deny blocks nothing.

If the server shouldn't be contacted at all, leave **Enforce verdicts** off. Nothing is inspected in that state.

**What the choice means for files.** Ordinarily, **Block the request** refuses a file during a failure and **Allow the request** lets it proceed. Two exceptions matter:

- Some failures can cause a file to be refused under either setting, and this can happen even when file checks are off.
- If Anthropic can't read whether your organization may use Inference hooks, a file goes through unchecked under **Block the request**, and your size limit doesn't apply.